**The `model` field of a chat**

`model` is a top-level string-or-null field in the response of the Compliance API's Get chat messages endpoint (`GET /v1/compliance/apps/chats/{claude_chat_id}/messages`). It names the model selected for the chat, for example `claude-opus-5`. The value may be null for legacy chats that never had a model recorded. The field belongs to the chat as a whole and sits beside `chat_messages`, as in `"model": "claude-opus-5"`.